Security teams with existing workflows for application security (AppSec) review, triage, and detection are, by Anthropic's account, adding its code-scanning product to them while leaving what they already have in place. Nothing gets ripped out, the company says. The product these teams are fitting in is Claude Security, and how they do so is one of the topics of Anthropic's webinar "Claude Security: Putting Claude to Work for Defenders".